# How to apply `/usage` recommendations in Claude Code with the `f` key

On Pro, Max, Ultra, Team, and Enterprise plans, the `/usage` screen in Claude Code lists recommendations, which are suggested changes shown one per row. Claude Code v2.1.305 or later can act on some of them for you.

1. **Open the screen.** Run `/usage` at the Claude Code prompt.
2. **Read the footer hint.** In `f to fix 2 of 3`, the 2 is the number of rows Claude Code will act on and the 3 is the number of rows displayed. A hint without `of`, such as `f to fix both`, means every displayed row is covered. No hint appears while Remote Control is connected.
3. **Press `f`.** Once any turn in progress has ended, Claude Code runs each `/effort` command that appears in a row without the word `run`. For `40%  Switch from max to high effort · /effort high`, it runs `/effort high`.
4. **Review the proposed changes.** Claude then receives a single prompt with one step for each other row it can act on. That prompt asks Claude to show you each change before making it.
5. **Run the `run` rows yourself.** A row ending in `run` and a command, such as `30%  Compact before you step away · run /compact`, is untouched by `f`. Type `/compact` at the prompt.
6. **Check what is left.** Rows with any other ending, such as `25%  Trim ~/code/api/CLAUDE.md · 49k tokens per request`, become a step in the prompt only in some cases, and nothing happens for the rest. When Claude shows no change for a row, follow that recommendation by hand.